**Q: If depression screening shows up only in a patient's history, Anthropic's procedure-coding skill wouldn't code it as a Medicare screening service, right?**

Right. The procedure-coding skill in anthropics/healthcare says Medicare preventive and screening services, the HCPCS Level II G0-codes, are coded only when the note documents that the specific service was performed at this visit. A topic appearing in history does not qualify. The skill's examples of these services are the annual wellness visit, advance-care-planning, depression or alcohol screening, and diabetes prevention. Each of them needs documentation that it actually took place during the encounter being coded.